When a session's Git requests begin failing with `403` on a self-hosted Claude Managed Agents server, the session may have reached its traffic cap. Each server totals a session's Git uploads and downloads, resetting the total whenever a sandbox picks the session up, and by default stops at 8 GiB (`8589934592` bytes). Operators can remove the cap with `0` or choose a size of `1048576` bytes or more. The setting is `git.max_session_transfer_bytes` (`CMA_GIT__MAX_SESSION_TRANSFER_BYTES`).